**The answering model after a Claude refusal**

In Claude Platform's refusals and fallback feature, the answering model is whichever model produced the reply once the requested model had declined. That model should also receive the turns that follow. Take a request to Claude Opus 5.5 that is refused and then completed by `claude-opus-4-8`, one of its permitted fallback models. The user's follow-up questions belong on Claude Opus 4.8, not on Claude Opus 5.5. The guidance is the same whether the switch came from server-side fallback, client-side fallback or a retry written by the developer.